When a merchant asks the ACME portal to add wall coverage and material to the ocean wall decals listing, neither value exists in the record, so a good reply requests them and makes nothing up. On last week's sales change, the reply should draw on the snapshot and daily series, where kids-room is the only category broken out, and admit that a full category split is missing. Both standards appear in the retail README of Anthropic's anthropics/commerce-agents repository.